Just before a game starts, an escape-room hint generator verifies that the venue still covers its own Claude requests. The developer is writing the error handler and wants to know which failures deserve another attempt.

The call is the Linked billing status check, `GET /v1/user_profiles/{id}`, in the Claude Platform OAuth beta. Three of its statuses sort like this:

| Status | What it tells the app |
| --- | --- |
| `400` | The beta header was left off, or `oauth_app_id` doesn't have the form of a client ID |
| `404` | No user profile has that ID |
| `503` | Try again, with backoff |

Of the three, only `503` calls for a retry. A `400` needs a corrected request, and a `404` needs a look at the stored `uprof_…` ID. Keep this handler separate from the unlink endpoint's, where a missing beta header yields `404` and `503` has its own recovery steps.